Suppose a chat product built on the Claude API finishes one stage of a long planning session and wants the history condensed at that point, before the next stage begins. One extra API call does it: the conversation goes out with a `compaction` parameter, a summary comes back where a reply would normally be, and later turns build on the summary. This application-timed summarization is named on-demand compaction. It is in beta and needs the `compact-2026-09-04` header.